Cloud resources at a laundromat payments startup are only created during a weekly change window, and the next one is five days away. The developer has already settled on the AWS account, region and name for a new S3 bucket and wants to make progress now.

Registration doesn't have to wait. For customer-owned storage in Enterprise Frontier Safeguards (EFS, in beta), registering through the Admin API tells Anthropic which Amazon S3 bucket you plan to use, and the bucket may not exist yet. The result is an External Storage, Anthropic's record of the bucket rather than the bucket itself.

In Python the call is `client.beta.organization.external_storage.create(...)`, with `type`, `account_id`, `bucket_name` and `region` inside `provider_config`. The Claude Console takes those registered details and fills in the setup file with them. An Organization Admin still has to get that file from the Console, even in an API-driven setup.